**Governance in CARTO's Claude integration**

CARTO makes three governance statements in its Claude marketplace listing. First, maps and workflows remain governed CARTO assets when Claude works with them. Second, Claude operates with the user's existing permissions. Third, actions are logged and attributable to the user. These are CARTO's own claims about how Claude works through the CARTO MCP Server, its Model Context Protocol server.